**I wrote a `read_console` method on my browser driver, so I assumed it would be on by default. Why isn't it? (Anthropic Python SDK)**

Implementing the member isn't enough for this one. In the browser toolset (`browser_toolset_20260801`), four member tools stay off when the `configs` option is unset: `file_upload`, `read_console`, `read_network` and `javascript_exec`. `configs` has the shape `{"<member>": {"enabled": bool}}`, and it switches a member on or off. With `MyBrowser` as your driver class:

```py
browser = MyBrowser(backend, configs={"read_console": {"enabled": True}})
```

Two of those four carry an extra requirement. You cannot enable `javascript_exec` or `file_upload` unless you also pass `confirm`, the approval callback that is asked before every call.